**Q: Can Claude make slide decks for us in the desktop app? We're on Claude for Government and I don't see any such option.**

It can, but the feature has to be turned on for you. Claude for Government release 2026.11.17.1 added two settings on the Config page, **Design in Claude Desktop** and **Slides in Claude Desktop**, which let members make designs and slide decks with Claude. Both were added in beta and are off by default, which is a likely reason you don't see the option. Ask an administrator to turn on **Slides in Claude Desktop** for decks, and **Design in Claude Desktop** if you also want to make designs.